**Q: What does the client side look like when a Zoom App syncs through my own Socket.io backend?**

The Zoom plugin's Collaborative Apps guide, in Anthropic's knowledge-work-plugins repository, calls this server relay and shows it in a few lines. The client opens a Socket.io connection to the backend, reads `meetingUUID` from `zoomSdk.getMeetingUUID()`, and joins a room named after that value. User actions go to the server as `action` events, and the app re-renders whenever a `state-update` event arrives:

```javascript
const socket = io('https://your-server.com');
const { meetingUUID } = await zoomSdk.getMeetingUUID();
socket.emit('join', { room: meetingUUID });

socket.on('state-update', (state) => renderApp(state));
socket.emit('action', { type: 'vote', option: 'A' });
```

The backend remains the source of truth, and the client renders the state it sends.